A Java service for a ski-resort operator asks Claude for snowmaking plans that usually fill one page. The developer sized the output limit for one page of text and is now puzzled that it seems too tight.

The limit also has to cover thinking, the reasoning Claude does before it replies. On Claude Opus 5.6, thinking counts toward `max_tokens` even when the thinking content isn't returned, so room must be left for tokens the service never displays. The field is `maxTokens` in Java and PHP, and `MaxTokens` in C# and Go.

Claude Fable 5.2 and Claude Mythos 5.2 treat `max_tokens` as a hard limit on total output, meaning thinking plus response text. On those two models the limit should be large whenever the effort level (the token-spending setting) is `high` or above.